Over several months, Sofia has installed a pile of skills in Claude Code, Anthropic's command-line coding tool. Skills teach Claude a workflow, and she suspects that some of hers take up room in her sessions without ever being used. So far she has been guessing which ones to keep.

The `/skill-doctor` command replaces the guessing with figures. She runs it inside a Claude Code session:

```
/skill-doctor
```

For each installed skill, it shows two things: what the skill costs in context, and how often Claude has invoked it. Reading the two together, Sofia can spot a skill that costs a lot and is seldom invoked. The command also helps someone building a plugin, who can see whether Claude has been invoking the skills they wrote and what each one costs.